**The "Executing Plugin Scripts" pattern**

"Executing Plugin Scripts" is a pattern from the plugin-dev plugin's command-development reference for running a plugin's own Node script from a Claude Code slash command. The frontmatter sets `allowed-tools: Bash(node:*)`, the body runs the script from the plugin directory through `${CLAUDE_PLUGIN_ROOT}` with the first positional argument `$1`, and a closing instruction asks Claude to review the output.

```markdown
---
description: Run custom linter from plugin
allowed-tools: Bash(node:*)
---

Lint results: !`node ${CLAUDE_PLUGIN_ROOT}/bin/lint.js $1`

Review the linting output and suggest fixes.
```